Missing position numbers get a shrug from a weather alerts app's checker: any Anthropic access event without one is skipped as old. That also hides an event whose number vanished last night.

In the Access Transparency transparency log (beta), the position is the leaf index, served as `transparency_log_leaf_index` on Activity Feed events. The exemption for events lacking it is narrow. Those served without an index on the verifier's first run are the pre-log history. From then on two rules apply. An event that had an index may never lose it. While the organization is enrolled, no event may newly appear without one.

The developer should record which events were unindexed on the first run and stop skipping by default. An event that has dropped its index fails the check, and during enrollment so does an unindexed event outside that recorded set.